**Q: We already have an OpenTelemetry collector configured for Claude Desktop. Can we get traces out of Cowork and Code too?**

Yes, with `otlpTracesEnabled`, a key that Claude Desktop v1.22209.0 (2026-07-16) added for third-party (3P) deployments. It also exports OpenTelemetry traces to your configured collector, the endpoint that receives the deployment's telemetry. The traces come from two places: Cowork tasks and Code sessions.

The key was released as a beta in v1.22209.0, and it was listed among the changes for 3P deployments.